After catching the login redirect on a user's laptop, a flashcard study app holds a one-time code, and its developer asks whether to redeem it locally or pass it to the server.

For on-device Sign in with Claude (beta), the client type settles where the last three steps run: exchanging the code at `https://auth.claude.com/v1/oauth/token`, validating the ID token, and creating or linking the account.

A public client, which has no client assertion, does all three in the app. A confidential client sends four values to its back end: the code, the code verifier, `nonce`, and the redirect URI. The back end performs the three steps and returns the product's session in the response body, not as a cookie. In either case the exchange should happen right away, because the code is single-use and expires after 5 minutes.